Rare delegation in one setup and ready delegation in another are both normal for Claude Fable 5.2. With short tasks and a bare-bones subagent tool, Anthropic saw it seldom hand work off; with an agentic coding product whose prompts encourage delegation, it did so willingly. Effort plays a part too. Running at higher levels such as `xhigh` or `max` in an agentic coding product, it launched subagents to check its own output, a behavior absent from Claude Fable 5.1 on identical tasks.